**`slack_channel_set_up_settings_conflict`: did any of my settings land, and should I resend?**

The request stored no setting, with one carve-out known as the reply mode exception, which concerns the channel's reply mode. This code comes with status `409` and means that another change overlapped your channel setup request in the Claude Tag API (beta, Claude Enterprise organizations only).

Resend the setup request if you still need it. Avoid building your next call on the `slack_channel_id` in `error.details`, though. The overlapping change might have removed the channel or replaced it, so that ID may no longer point to the channel that your request set up.